# Comparison: What Each Data Source Contributes in Windsor.ai for Organic Traffic

Windsor.ai for Organic Traffic is a Claude plugin that draws on several data sources. The table sets five of them side by side, using what the plugin's marketplace listing says about each.

| Data source | What the listing says the plugin shows | Breakdown |
|---|---|---|
| Google Search Console | Clicks, impressions, click-through rate (CTR) and position | By query and page |
| Google Analytics 4 (GA4) | Sessions, engagement and key events from organic search and AI assistants | By landing page |
| Bing Webmaster Tools | Bing search performance | Not specified |
| Tools including Semrush, Ahrefs and SE Ranking | Keyword rankings and backlinks | Not specified |
| PageSpeed Insights | Core Web Vitals and performance score | Top organic landing pages |

AI traffic appears in two different places. On the Google Search Console side, the listing names clicks from Google's generative AI features: AI Overviews, AI Mode and Discover. On the GA4 side, it names sessions, engagement and key events that come from AI assistants. Branded and non-branded queries are listed with the Google Search Console data.

Two slash commands run technical checks, each against its own tool. The `/index-check` command uses URL inspection in Search Console to examine how Google indexes a list of URLs and what state the property's sitemaps are in. The `/page-speed-check` command takes its Core Web Vitals and performance score from PageSpeed Insights and applies them to the site's top organic landing pages.